**Q: I want to use a third-party app that runs on Claude, and I'd like Anthropic to charge me for the usage rather than pasting in my API key. Is there a feature for that?**

Yes, it's called linked billing. An administrator of your Claude Console organization, meaning a member with the Admin or Billing role, links the organization to the app. From then on, your organization pays Anthropic directly for the Claude usage in that app, and no API key changes hands.

Linked billing is in beta, and not every app offers it yet, so first check whether the app you have in mind lets you link your Claude organization.